Before committing to a full integration, a site reliability engineer named Dmitri wants to see from his terminal what comes back when he asks the Claude API about one group. He would rather not write a program for a thirty-second check.

One curl command against the Get Compliance Group endpoint, `GET /v1/compliance/groups/{group_id}`, does it:

```bash
curl https://api.anthropic.com/v1/compliance/groups/$GROUP_ID \
    -H 'anthropic-version: 2026-10-21' \
    -H "Authorization: Bearer $ANTHROPIC_COMPLIANCE_API_KEY"
```

Two shell variables need values first. `GROUP_ID` holds the group's tagged ID, such as `rbac_group_abc123`, and `ANTHROPIC_COMPLIANCE_API_KEY` holds the compliance API key, sent as a Bearer token. The other header sets `anthropic-version` to `2026-10-21`. On success Dmitri gets a 200 response with a JSON object describing the group, including its `name`, `roles` and `source_type`.